**merchant-mcp-server (anthropics/commerce-agents)**

merchant-mcp-server lives in `merchant-agent/managed-agents/` of Anthropic's GitHub repository anthropics/commerce-agents. It is the MCP server that a hosted merchant agent, running on the Managed Agents API (beta), calls over streamable HTTP. The server exposes the merchant tools over a `MerchantBackend`, the component that connects to the merchant's own systems. By default it serves the mock merchant from the repository's retail example.

```
hosted agent  ──MCP (streamable HTTP)──►  merchant_mcp_server.py  ──►  MerchantBackend  ──►  your systems
```